**The return value of `SDKAuth`**

`SDKAuth` is the Zoom Windows Meeting SDK call that starts authentication with a JWT (JSON Web Token), and it returns an `SDKError`. The Zoom plugin's authentication guide reads that value in two ways. A result of `0`, named `SDKERR_SUCCESS`, means the call was accepted and the app should wait for the authentication callback. A non-zero result is an immediate error, and the guide's advice is to check the JWT format.

```cpp
SDKError err = g_authService->SDKAuth(authContext);
std::cout << "SDKAuth returned: " << err << std::endl;
```